**Am I stuck firing thirty separate requests to get a day-by-day view of November's project costs?**

One request covers it. Add `time_bucket_width` with the value `1d` to a Usage and Cost Analytics API report grouped by project or project tag, and each day gets its own rows.

```python
import anthropic

client = anthropic.Anthropic()

rows = client.beta.organization.analytics.cost.list(
    starting_at="2026-11-01T00:00:00Z",
    ending_at="2026-12-01T00:00:00Z",
    group_by=["claude_project_id"],
    time_bucket_width="1d",
    limit=1000,
)
```

This Python example spans 30 days, within the maximum of 31 days for a daily report. Don't assume that the same range holds if you go finer than a day or add other dimensions, since separate limits on grouping by project or project tag govern those cases. The grouping is in beta and open only to Claude Enterprise organizations with access to project tags.